Twelve pages of Zoom Phone developer documentation were processed for one skill in the partner-built Zoom plugin for Claude. They cover getting started, creating an app, a first app, integrating with Zoom Phone, call data, call handling, outbound calls, outbound SMS, Smart Embed (one page plus a separate guide), migration, and webhook migration. That inventory appears under the heading "Processed pages" in the source map of the Zoom Phone skill, in the GitHub repository anthropics/knowledge-work-plugins.